**I already restricted `allowed_hosts` on my Managed Agents vault credential. Isn't `injection_location` redundant?**

No, the two settings are independent and answer different questions. On an `environment_variable` credential in a Claude Managed Agents (beta) vault, the sandbox holds a placeholder that is exchanged for the real secret on outbound requests. The `allowed_hosts` array inside `networking` determines which destination hosts get that substitution. The `injection_location` object determines which parts of the request get it: headers, body, or both.

Consider a credential limited to `api.notion.com`. The host list keeps the key away from other domains, but it says nothing about headers versus bodies. Adding `"injection_location": {"header": true}` at creation confines substitution to header values on requests to that host.